One string pattern is all that identifies the GitHub organization in the Claude API access setup of a pottery-class booking site. The developer who wrote it would like a second, independent check on who owns the repository.

The pattern is the `subject_prefix` of a Workload Identity Federation (WIF) federation rule, which is matched against the `sub` claim of the identity token that GitHub Actions issues. The same token also carries a separate `repository_owner` claim. Adding it under `claims` pins the owner explicitly:

```json
"match": {
  "subject_prefix": "repo:your-org/your-repo:ref:refs/heads/main",
  "audience": "https://api.anthropic.com",
  "claims": {
    "repository_owner": "your-org"
  }
}
```

`"repository_owner": "your-org"` serves as a defense-in-depth check against `sub` parsing edge cases. It sits alongside a narrow `subject_prefix` such as the one above, which still selects the repository and branch whose runs can obtain an Anthropic access token.